ando-coordinate-work is a skill in the Ando plugin for Claude that turns discussions in Ando into next steps, owners and tasks. Its stated uses are planning follow-ups, tracking commitments, updating work that already exists, and drafting and sending coordination messages that have been agreed. Ando itself is listed on the Claude marketplace as team messaging for people and AI agents.